**Q: I keep seeing Mid-Ohio Food Collective come up as a Claude customer. Who are they, exactly?**

Mid-Ohio Food Collective is Ohio's largest food bank and the subject of a customer case study published by Anthropic. It is a nonprofit that serves a 20-county region across central and eastern Ohio. Its reach into those counties comes through more than 500 partner agencies and programs. Less visibly, it is also a software maker: it develops FreshTrak, a platform that runs at pantries, soup kitchens, shelters and food banks across the country, and its team builds that software with Claude.